**Q: If one connector is down, do the accounts in my estate brief all get stamped "pending"?**

Not necessarily. In Step 4 of the estate-and-tax-brief skill in Anthropic's Claude for Financial Advisors plugin, the Connector Placeholder Convention (the rule for handling unavailable data) turns on the data, not on the list of systems. If one system is unavailable but another returned an account's titling and beneficiary, the brief carries that value and names the system.

The placeholder applies only when no system returned the value and the advisor hasn't supplied it. Claude is then told to say where the data would come from, offer the manual fallback of pasting or uploading the account list or titling, continue without waiting, and mark that account's rows "— pending [custodian]".